`"traces": {"content_mode": "content"}` is the entry that asks the Anthropic Python SDK to record content in its OpenTelemetry spans. It goes inside the dict passed as `open_telemetry` when the client is constructed. Note the nesting: `content_mode` sits one level down, under `traces`. The example also sets `tracer_provider`, a sibling key of `traces` that selects a specific tracer provider for this client.

```python
from anthropic import Anthropic
from opentelemetry.sdk.trace import TracerProvider

provider = TracerProvider()

client = Anthropic(
    open_telemetry={"tracer_provider": provider, "traces": {"content_mode": "content"}}
)
```